**Our repo takes outside contributions. Could a stranger's CI run end up with Claude API access through our federation rule?**

*We use workload identity federation so GitHub Actions jobs get tokens from Claude Platform.*

Two precautions close that door, and you need both. First, leave `"event_name": "push"` in the claims that your Admin API federation rule matches. Outsiders can start some other events on main, so matching the branch alone doesn't keep them out. Second, turn on protection for main itself. The rule accepts any job started by a push to main, which means whoever can push there can run a job that qualifies.

```python
match={"audience": "https://api.anthropic.com",
       "claims": {"repository_id": "<repo-id>", "repository_owner_id": "<owner-id>",
                  "ref": "refs/heads/main", "event_name": "push"}}
```

That `match` value is passed to `client.beta.organization.federation.rules.create` in the Python SDK, a call that requires an `org:admin` OAuth token.